The word `system` appears in two positions in a Claude API request, and both carry operator instructions. As a top-level parameter, `system` holds the system prompt. As a role, in an entry such as `{"role": "system", "content": "Terse mode enabled - keep responses under 40 words."}` within `messages`, it marks a mid-conversation system message. That second form is intended for instructions that show up after the conversation has begun, for example a mode switch. It is model-gated, so it works only with models that support mid-conversation system messages.